Volunteers at a food bank complain that the shift-planning app inside Zoom asks for permission each time they open it, even minutes after they approved it. Amara, who maintains it on weekends, needs a way to skip the prompt for people who are already signed in.

In the Zoom plugin's In-Client OAuth example (zoom-apps-sdk skill, Anthropic's knowledge-work-plugins repository), the frontend asks its backend before starting authorization:

```javascript
const response = await fetch('/api/auth/status');
const { authorized } = await response.json();
if (authorized) {
  showApp();
  return;
}
```

The backend decides what "authorized" means:

```javascript
router.get('/api/auth/status', (req, res) => {
  const tokens = req.session.tokens;
  const authorized = tokens && tokens.expires_at > Date.now();
  res.json({ authorized });
});
```

A user counts as authorized only when tokens exist in the session and their `expires_at` is later than the current time. Otherwise the frontend goes on to fetch a challenge and call `zoomSdk.authorize()`.